# Test plan: validating client toolset entries before sending them

A client toolset is a single entry in the Claude Messages API `tools` array that declares a fixed group of Anthropic-defined member tools. There are two: `computer_toolset_20260801` and `browser_toolset_20260801`. This plan covers a local validator that catches mistakes the API would reject.

**Baseline fixture.** This entry turns on the `javascript_exec` member and sets a cache breakpoint:

```json
{
  "type": "browser_toolset_20260801",
  "configs": {
    "javascript_exec": { "enabled": true }
  },
  "cache_control": { "type": "ephemeral" }
}
```

**Cases that must pass**

1. The baseline fixture, unchanged.
2. A member left out of `configs`, set to `{}`, or given its default value again. All three mean the same thing: the member keeps its defaults.
3. The computer and browser toolsets declared in one request.

**`configs` cases that must fail**

4. A key that isn't a member name.
5. A member value with a field other than `enabled` or `defer_loading`.
6. Every member disabled. The message should tell the developer to drop the entry instead.

**Cases the API answers with `invalid_request_error`**

7. `strict: true` on the entry.
8. `input_examples` on the entry.
9. A code execution caller in `allowed_callers`, since toolsets don't support programmatic tool calling.
10. A `tool_choice` of type `tool` that points at the toolset or one of its members. Suggest `auto`, `any` or `none`.
11. The same toolset listed twice.
12. A tool named `browser` next to `browser_toolset_20260801`, or one named `computer` next to `computer_toolset_20260801`.